**Nothing changed in our request body except the model, from Claude Sonnet 4.6 to Claude Sonnet 5. We never send `thinking`. Is there anything in the request I should still look at?**

Look at `max_tokens`. An absent `thinking` field means opposite things on these two models. Claude Sonnet 4.6 handled such a request with no thinking at all. Claude Sonnet 5 handles the identical request with adaptive thinking, because that is its default.

The catch is how the limit works. `max_tokens` is a hard ceiling on total output, and thinking counts toward it along with the response text. A number chosen when only the reply consumed tokens now has to cover reasoning too. Revisit the value for every workload that ran without thinking on Claude Sonnet 4.6.